**Q: Where do I find the small stuff `prefix_diff.py` lets slide? Our JSON keys move around and I expected mismatches.**

Key order is ignored, which explains the absence of mismatches. `prefix_diff.py` compares consecutive Claude API requests the way the preserved-thinking check does on models such as Claude Fable 5.1, skipping what the API skips. The prefix comparison also leaves out the `thinking` blocks themselves. Their sequence is covered separately by the `CHAIN-BREAK` line, which fires on a mid-sequence removal or a reorder. For the smaller tolerated cases, read the header at the top of the script. Two examples it lists are a tool field left at its default value and a single turn split across several messages. Differences outside the ignored cases count as edits.